Developers with Go 1.26.11 or newer can install Anthropic's Claude API command-line tool from source. The package path is `github.com/anthropics/anthropic-cli/v2/cmd/ant`, and the full command is `go install github.com/anthropics/anthropic-cli/v2/cmd/ant@latest`. For the shell to find the `ant` binary afterward, `PATH` needs to include `$(go env GOPATH)/bin`, the directory where Go puts it. Running `export PATH="$PATH:$(go env GOPATH)/bin"` appends that directory when it is missing.